The characters-per-token rate in Anthropic's legal summarization estimate, about 1 token per 2.8 characters, was measured from a real request. Anthropic ran its example summarization prompt on the sample sublease agreement, and the request consumed about 105,000 input tokens on Claude Opus 5.5 and about the same on Claude Haiku 5.5. The estimate then applies this rate to agreements of 300,000 characters and lists 108,000 input tokens for each.